# Email thread: vaults, Foundry and the MCP connector

**From Dana:** I read that Claude Managed Agents keeps MCP secrets in a vault. Our ticket summarizer runs on Microsoft Foundry and talks to a remote Model Context Protocol server. Can we use that design there?

**From Ravi:** You have the design right. In Managed Agents you declare the MCP servers on the agent, and every session points to a vault for its credentials, so secrets never enter the agent definition. Foundry is the obstacle. There the MCP connector is listed only for the Messages API, in beta, for all models. The platforms that list it with Managed Agents are the Claude API, Claude Platform on AWS and Claude Models on Google Cloud (Anthropic managed).

**From Dana:** Then what does a Foundry call need?

**From Ravi:** Put the server in `mcp_servers` and add a matching `mcp_toolset` to `tools`. Send one of two beta headers, `mcp-client-2026-11-21` or `mcp-client-2025-11-20`. Our server uses OAuth, so our code fetches and refreshes the token and passes it as `authorization_token`.

**From Dana:** Would another model take us out of beta? I am filling in the service's fact sheet, which also has a row for data handling.

**From Ravi:** No model does, because the connector is in beta on all of them, in both APIs. For the data row, write that it is not eligible for zero data retention and not eligible for HIPAA. Those terms cover `/v1/messages` requests with `mcp_servers`, and that data is retained according to standard policy.